A retailer's internal dashboard lists claude.ai projects beside their cost codes. Its developer added a cleanup rule: whenever a lookup returns `404`, mark the project as gone and drop the row. Soon a team complains that its active project vanished from the dashboard.

The rule assumes too much. The dashboard reads from the Admin API for project tags, which is in beta for eligible Claude Enterprise organizations and handles labels such as `cost_code` = `CC-4410`. A `404` from these endpoints doesn't necessarily mean that the project doesn't exist. Deleted projects return it, but so do projects protected with trusted devices, other organizations' projects, and projects that claude.ai creates for a feature of its own.

Those four cases aren't the complete set either, since other projects can return `404` too. A better rule keeps the row and marks it as unreachable through the tag endpoints until someone confirms the cause.